One report fixes one bug, but blocking an attacker's path to a piece of code protects against all the bugs in it, known or still undiscovered. Complex code gives the most leverage under this reasoning when it can be shifted from reachable before authentication to reachable only after it, or from 0-click (no victim action needed) to 1-click. This comparison of vulnerability reports with reachability gates is the rationale given by the Default Attack Surface Reduction stage of the Claude Security plugin's attack-surface-analysis skill.